Yuki's job downloads a month of token data in several requests, and after a long pause it sometimes fails midway with HTTP 410. It pages through the legacy Claude Enterprise endpoint `GET /v1/organizations/analytics/usage_report` with a `read:analytics` API key.

When `has_more` is true, the job passes the opaque `next_page` cursor as the `page` parameter and keeps the other parameters unchanged. When `has_more` is false, `next_page` is null and the loop ends.

```bash
curl -G https://api.anthropic.com/v1/organizations/analytics/usage_report \
    -H "Authorization: Bearer $ANTHROPIC_API_KEY" \
    -d 'starting_at=2026-09-01T00:00:00Z' \
    -d "page=$NEXT_PAGE"
```

Here `$NEXT_PAGE` holds the previous response's `next_page`. A cursor can expire after the underlying data refreshes, which produces the 410, and pagination must then restart from the first page. New integrations should use `GET /v1/organizations/analytics/usage`.